Continuing a shared Claude Science chat creates a chat of your own that keeps a copy of the shared messages and files, including any files your teammate attached. The teammate's chat doesn't change. This option is available on a computer for chats shared within your organization, on Team and Enterprise plans that don't have HIPAA compliance enabled.